# Decision guide: choosing a Zoom Calendar API operation

This guide matches common goals to operations in the Calendar reference (`references/calendar.md`) of the partner-built Zoom plugin in anthropics/knowledge-work-plugins. Each operation is shown with its method, path and operation ID.

**To get free/busy information for several calendars,** use POST `/calendars/freeBusy` (`Queryfreebusy`), which queries a set of calendars.

**To find the color definitions for calendars and events,** call GET `/calendars/colors` (`Getcolor`).

**To see which calendars are in a user's own calendarList,** call GET `/calendars/users/{userIdentifier}/calendarList` (`ListcalendarList`).

**To put an existing calendar into that list,** send POST to the same path (`InsertcalendarList`).

**To handle one calendar already in the list,** address `/calendars/users/{userIdentifier}/calendarList/{calendarId}`. Choose GET (`GetcalendarList`) to fetch it, PATCH (`PatchcalendarList`) to update it, or DELETE (`DeletecalendarList`) to take it out of the list.

**To import an event to a calendar,** choose POST `/calendars/{calId}/events/import` (`Importevent`).

**To quick-add an event instead,** choose POST `/calendars/{calId}/events/quickAdd` (`Quickaddevent`).

**To decide where to look things up,** separate two needs. Discovering which endpoints exist is the job of the reference file, which is meant for discovery and inventory. Orchestration patterns are in the rest-api skill's `examples/` directory, and the reference says not to treat that directory as the canonical source of path names.